**Q: How does a Claude Agent SDK agent get terminal access? Do I have to write my own command-running tool?**

You don't. The SDK has a built-in tool named `Bash` for running commands in the terminal. Include it in the allowed tools, the option that pre-approves tools for the agent. With the Python SDK:

```python
options = ClaudeAgentOptions(
    allowed_tools=["Read", "Glob", "Bash"], permission_mode="acceptEdits"
)
```

With the TypeScript SDK, inside the argument to `query`:

```typescript
options: {
  allowedTools: ["Read", "Glob", "Bash"],
  permissionMode: "acceptEdits"
}
```

Both snippets pre-approve `Read`, `Glob` and `Bash`, while `acceptEdits` auto-approves file edits. The SDK handles tool execution itself, so there is no command runner for you to implement.